**Q: Hostile witness vs. neutral third party: how does deposition-prep change the questions?**

The deposition-prep skill in Anthropic's claude-for-legal litigation-legal plugin gives these two witness postures different question styles.

For an adverse or hostile witness, it calls for cross-examination style. Questions are closed and leading, and each one covers one fact at a time. The skill's phrase for this is "Build the box."

With a neutral third-party witness, the skill prescribes a mix. Open questions are often used to get the story, and closed questions are used to pin down specifics. Claude is told to settle which posture applies before drafting any questions for the outline.